**Permission rule (Claude Code)**

A permission rule is an entry in Claude Code's settings that allows, asks about, or denies a tool invocation. It decides based on the tool name and an argument pattern. Claude Code evaluates rules in a fixed order, deny first, then ask, then allow, and the first match wins. Rules are fine-grained controls layered over the permission mode, which is the session's broader baseline approval behavior.